When one social studies lesson is split into below, at and above versions, students in all three groups should still investigate the same essential question, work within the same source context and complete the same core task, wherever that is pedagogically possible. The supports around the work are what change from tier to tier. Anthropic's `k12-lesson-differentiation` skill gives Claude this instruction in its social studies reference file, where it is rule R6 and carries the name "Invisible modifications."